A developer is adding a chat helper to a home-repair app and hand-building the HTTP calls to Claude on Google Cloud. One feature writes a job summary that can arrive as a whole, while the chat window should show text as it is produced. He is unsure how the address differs between the two.

Claude Models on Google Cloud (Google managed) receives requests at an Agent Platform endpoint URL, and the ending of that URL depends on the kind of request. An ordinary call, such as the job summary, goes to a URL that finishes with `:rawPredict`. A streaming call, which suits the chat window, replaces that suffix with `:streamRawPredict`. The app therefore needs both forms of the URL. In each case the endpoint URL also names the model, so a cURL request omits `model` from its body.